Eighty days after launch, the developer of a piano-tuning scheduler looks for the job that should refresh the server certificate on Claude's connection to his MCP server. `kubectl get cronjobs` shows nothing in the namespace.

He deployed MCP tunnels for Claude Platform (research preview) with the Anthropic Helm chart in manual mode:

```yaml
setup:
  enabled: false
```

That setting stops the setup component from running, removes the cert-renew CronJob, and means the chart makes no API calls at all. Renewal is therefore his job. He signs a fresh server certificate with the private key of the CA he generated at install time, `data/ca.key`. The standard openssl commands issue the server certificate for 90 days, so his deadline is close. The CA key has to live somewhere durable and secure, because every renewal depends on it.